**One case in my eval scored zero and I'd love to read what Claude actually said and which tools it called, but there's nothing to click in the report. I'm using the claude-api skill's report builder. What did I skip?**

Most likely the trace files. The report builder reads `traces/<id>_rep<k>.json` as the transcript for each case, and it expects these files in every variant directory, both `baseline` and each `v<N>`. When they are absent, the report has no click-through and the app's behaviour can't be audited.

Producing them is the runner's job, alongside `results.jsonl`. Each trace is a JSON list of the turns in the full conversation for that case: system, user, assistant, tool call and tool result.